**Whom to ask about operating Managed Agents yourself**

An infrastructure group that already runs sandboxes for Claude Managed Agents on its own machines might ask whether the rest of the service can run there too. A release on November 12, 2026 made that possible: every part of the Managed Agents service could be run on customer infrastructure. The offering was named self-hosted Claude Managed Agents, and the route to requesting it was the customer's Anthropic account team.